**Q: My eval functions are written and my test cases are saved in a JSON file. Do I just pass the filename to `run_eval`?**

Not the filename. In the Python eval pipeline from the Claude Academy course "Building with the Claude API", `run_eval` receives the loaded dataset and loops over its test cases, so you read the file first and pass in the parsed data:

```python
with open("dataset.json", "r") as f:
    dataset = json.load(f)

results = run_eval(dataset)
```

`json.load` turns the contents of `dataset.json` into the `dataset` object. `run_eval` then sends every test case through Claude and the grading step, and `results` holds the collected list. Expect a wait, because a full dataset can take around 30 seconds even with Claude Haiku.